A developer building a parcel-tracking assistant pastes the courier's API key into the agent's instructions so that its scripts can call the courier. It works, but the key now sits in text the model reads on every turn.

Claude Managed Agents (beta, header `managed-agents-2026-04-01`) has a proper home for that key: a vault, which stores secrets for sessions. Every secret belongs in a vault, and keys should stay out of system prompts, agent definitions and messages.

The developer removes the key from the prompt and stores it as a vault credential. Creating the vault is not enough to put it to use. Its ID has to be passed in `vault_ids` when the session is created, or when the deployment is created. The SDK spelling varies: `vault_ids` in Python, `vaultIds` in Java, `vaultIDs` in PHP, `VaultIds` in C# and `VaultIDs` in Go.